**Allow local MCP servers and older Claude Desktop versions**

**Allow local MCP servers** is a switch on the **Connectors** page under **Desktop 3P**. In Claude Desktop on third-party (3P), versions before 20.24353.0 depend on it to reach Claude in Chrome, Anthropic's browser extension: while the switch is off, those versions don't connect to the extension. An admin who turns on Claude in Chrome should therefore keep the switch on if any device in the organization runs a version earlier than 20.24353.0.